**Where do `Box` and `Text` come from in a Claude Code mod, and how do I lay things out with them?**

Get them inside the `ui.render` hook from `$.ui.resolve(e)`, which gives you the elements the current app can draw. The hook then returns an element tree, such as a `Box` holding other boxes, text and buttons. `Box` accepts props such as `flexDirection` (`'row'` or `'column'`), `columnGap` and `children`, while `Text` takes `children`.

```javascript
const { Box, Text, Button } = $.ui.resolve(e)
return Box({
  flexDirection: 'row',
  columnGap: 2,
  children: [
    Text({ children: ['Counter'] }),
    Text({ children: ['Count: ' + count] }),
  ],
})
```

Here `e` is the event passed to the hook, and `count` is a module-level variable in your JavaScript file.